Mei is writing a browsing tool for MCP servers that collects its entries from the MCP Registry (currently in preview). One publisher labelled two old releases `2025.06.18` and `2025-06-18`. Her version parser rejects both, so her workaround is to list them in whatever order they arrive.

The Registry allows both strings, since it supports any version string format, but both are non-semantic dates. For an MCP Registry aggregator such as Mei's tool, the recommended rule is to compare the published timestamp when neither version is a valid semantic version. She should order the two releases by when each was published to the Registry. Before that, she should check for the "latest" mark, because a version marked as "latest" is treated as later under the first listed rule.

Aggregators SHOULD follow these rules; they are recommendations, and the preview may bring breaking changes or data resets.